Nothing happens, and nothing complains. A developer building a pet-clinic appointment assistant starts a session against an agent hosted on her iMac, this time with saved clinic notes attached. The session sits idle, and no error event ever arrives.

This symptom matches an unprepared macOS host for memory stores in Claude Managed Agents self-hosted sandboxes (beta on the Claude API). Her worker, the process that claims work items, has to create each store's directory under `/mnt/memory`. Without the macOS setup it can't, so it fails the work item, and the session stays idle with no error event.

She can check the host with:

```bash
ls -ld /mnt /mnt/memory
```

If those paths are missing, she creates `/System/Volumes/Data/mnt/memory`, owned by the worker's user, and maps `/mnt` to `/System/Volumes/Data/mnt` through `/etc/synthetic.conf`. Both steps need administrator rights.